A code reviewer at a game studio, Lucía, notices that a teammate misspelled the name of an environment variable in a stored secret that was created last week. The proposed fix is a one-letter edit, and she wants to know what applying it will do.

The name lives in `secret_name`, inside the `auth.environment_variable` configuration of the `anthropic_beta_vault_credential` resource in the Anthropic Terraform provider. `secret_name` is a string holding the name of the environment variable, and it is immutable after create. It cannot be updated in place, so any change to it replaces the resource: Terraform destroys the credential and re-creates it.

Lucía tells her teammate that even this one-letter correction means a destroy and a re-create. The secret value in the same block behaves differently, since `secret_value_wo` can be sent in place by changing `secret_value_wo_version`.